`status` in an Enterprise Frontier Safeguards (beta) Safety Case file has a `type` of `open` or `closed`. Your team gets 7 calendar days from `created_at` to respond. `status.reason` appears only in a closed file, and is `null` if Anthropic gave no reason. Otherwise it is an object whose `type` is one of these:

- `responded` means Anthropic has your response.
- `window_ended` means no valid response came within 7 calendar days of `created_at`.
- `ended_by_anthropic` means Anthropic ended the case before the 7 days were up.

Anthropic can add values to this list.